The infra-versus-model check examines how the runner of a Claude API eval (the code that executes each case) treats six events:

- a timeout
- an API or rate-limit error that remains after retries
- output that cannot be parsed
- a response cut off at `max_tokens`
- a tool that threw
- a grader that itself failed

The runner fails the check if it silently scores any of these as 0, or as a pass, and mixes them in with real answers. In that situation the eval's headline number is contaminated.